# How to look up a Claude Managed Agents agent in Terraform

The Anthropic Terraform provider manages an Anthropic organization and its Claude Managed Agents resources as code. It is public beta software, so breaking changes may require configuration updates. To read an existing agent, use its `anthropic_beta_agent` data source.

**1. Declare the provider.** The only official source address is `anthropics/anthropic`, and `terraform init` installs it from the Terraform Registry.

**2. Name the agent.** One argument is mandatory: `agent_id`, a String that uniquely identifies the agent to retrieve.

**3. Choose a version if you need one.** `version` is an optional Number. Leave it out and you get the most recent version of the agent. Any value you do set must be 1 or higher.

**4. Add beta header values if you need them.** `betas` is an optional List of String whose entries go into the `anthropic-beta` header. They supplement two other sets of values: `managed-agents-2026-04-01`, which is always sent, and the provider's own `betas`.

```hcl
terraform {
  required_providers {
    anthropic = {
      source = "anthropics/anthropic"
    }
  }
}

variable "agent_id" {
  type = string
}

variable "extra_betas" {
  type = list(string)
}

data "anthropic_beta_agent" "example" {
  agent_id = var.agent_id
  version  = 2
  betas    = var.extra_betas
}

output "agent_name" {
  value = data.anthropic_beta_agent.example.name
}
```

**5. Read the results.** Fourteen read-only attributes come back: `archived_at`, `created_at`, `description`, `execution_identity`, `id`, `mcp_servers`, `metadata`, `model`, `multiagent`, `name`, `skills`, `system`, `tools` and `updated_at`. Of these, `metadata` is a Map of String, while `mcp_servers`, `skills` and `tools` are attribute lists.